**I'm drafting a charter for our MCP working group and wanted it to be self-contained, so I started pasting in all the general rules that groups operate under. Is that the right approach?**

Take the pasted rules out. A charter for a Model Context Protocol (MCP) working group or interest group records five things about that particular group and nothing more: its mission, its scope, its leadership, its membership and its operations.

The general rules are in "Working Groups and Interest Groups", and they apply to every group already, so a charter does not restate them. As a test for each paragraph of your draft, ask whether it describes your own group under one of those five headings. A paragraph that only repeats a rule shared by all MCP groups should be cut.